An equipment-rental company runs a Ruby storefront, a Go worker and an old PHP admin panel. All three receive rental contracts as PDFs, and each team needs the plain text before requesting a summary from Claude.

Anthropic's legal summarization examples extract PDF text with one library per language:

| Language | Library |
| --- | --- |
| Python | `pypdf` |
| TypeScript | `pdf-parse` |
| C# | `PdfPig` |
| Go | `github.com/ledongthuc/pdf` |
| Java | `org.apache.pdfbox:pdfbox` |
| PHP | `smalot/pdfparser` |
| Ruby | `pdf-reader` |
| Rust | `pdf-extract` |

The storefront can use `pdf-reader`, the worker `github.com/ledongthuc/pdf`, and the admin panel `smalot/pdfparser`. In each case the library converts the PDF's contents to text. The examples then clean that text by removing page numbers and extra whitespace before it goes to Claude.